Montgomery County Food Bank planned to extend its work with Claude in the months after Anthropic's case study was written. The food bank was adding a GPS routing system that year. President and CEO Scott Burns planned to use Claude Fable on the strategic plan, which he aimed to finish by year end. He wanted an estimated return for every fundraising and program effort, so that he could direct resources to where they reach the most neighbors.